Under `egress` in `cma-values.yaml`, the `clusterCIDRs` key names extra addresses to block for the sandbox pods of self-hosted Claude Managed Agents on Kubernetes. It matters in an install with `egress.mode: publicInternet`, because a cluster's API endpoint usually has a public address. Put that endpoint in the list, along with any pod, service or node range that falls outside the four private ranges the `cma-sandboxes` Helm chart already blocks: `10.0.0.0/8`, `172.16.0.0/12`, `192.168.0.0/16` and `100.64.0.0/10`.

```yaml
egress:
  mode: publicInternet
  clusterCIDRs:
    - 203.0.113.10/32   # the cluster's API endpoint
```